**Troubleshooting the Telegram Plugin for Claude Code**

*A group added with `--no-mention` still misses ordinary messages.* Telegram's server-side privacy mode, on by default for bots, filters group traffic down to @mentions and replies before it reaches the plugin's code. Local config cannot override it. Send `/setprivacy` to @BotFather, select the bot and choose Disable.

*The bot ignores a message in a group with `requireMention: true`.* Check whether the message fits one of the three triggers: a structured `@botusername` mention, a reply to something the bot sent, or a match for a regex in `mentionPatterns`. The patterns are set as a JSON array:

```
/telegram:access set mentionPatterns '["^hey claude\\b", "\\bassistant\\b"]'
```

*A new person's direct message gets no pairing code.* Look at `dmPolicy`, which governs senders who are not on the allowlist. The default, `pairing`, drops the message and answers with a code, but `allowlist` drops it silently with no reply. Static mode is another possible cause: `TELEGRAM_ACCESS_MODE=static` fixes the configuration to what was on disk at boot, and pairing, which needs runtime writes, is unavailable there.

*Nothing gets through, even from allowlisted users.* The `disabled` policy drops everything, groups included. The policy is changed with:

```
/telegram:access policy pairing
```

*Long replies break at awkward points.* Telegram rejects any message over 4096 characters, and the plugin splits replies at `textChunkLimit`. A `chunkMode` of `length` cuts exactly at the limit; `newline` prefers paragraph boundaries.